**Decision guide: where should a control on your agent go in Claude Managed Agents?**

Start from what you want to restrain. The Claude Agent SDK offered hooks, plan mode and a turn limit inside your own process. Claude Managed Agents (beta) runs the loop on Anthropic's infrastructure, so each control has a new home.

**You want to inspect calls to a tool that you wrote.** Put the check in your event loop. A custom tool, declared as `{"type": "custom", ...}` on the agent, runs only when your client handles its `agent.custom_tool_use` event. Logic from a `PreToolUse` or `PostToolUse` hook fits beside the handler that produces the result.

**You want to see every call to a built-in tool.** Set that tool's `permission_policy` to `always_ask`. Built-in tools execute in the session sandbox, and this policy is what brings each call to you for review. You answer paused calls with `user.tool_confirmation` events.

**You are content for the server to judge built-in calls.** Choose `auto`, knowing the cost: whenever the server evaluates a call as safe, the call proceeds and your client never gets to review it. A hook that had to fire on every call cannot be rebuilt on `auto`.

**You want a plan before any action.** Run a planning-only session, and start a second session to execute what the first one produced.

**You want to cap how long the agent goes on.** Keep your own tally of turns in place of `max_turns` (TypeScript: `maxTurns`).

**You want to shape the text going in or out.** Handle slash commands and output styles in the client, ahead of sending `user.message` or once `agent.message` has arrived.